**Q: We're on Claude Platform on AWS. Can I reuse my `api.anthropic.com` upload command unchanged?**

No, three things change. The host becomes the regional endpoint `aws-external-anthropic.$AWS_REGION.api.aws`, the bearer token is your `ANTHROPIC_AWS_API_KEY`, and the request adds an `anthropic-workspace-id` header holding your workspace ID. The Upload File call (beta Files API) then looks like this:

```bash
curl https://aws-external-anthropic.$AWS_REGION.api.aws/v1/files \
    -H 'Content-Type: multipart/form-data' \
    -H 'anthropic-version: 2026-10-21' \
    -H "Authorization: Bearer $ANTHROPIC_AWS_API_KEY" \
    -H "anthropic-workspace-id: $ANTHROPIC_AWS_WORKSPACE_ID" \
    -F 'file=@/path/to/file'
```

The `/v1/files` path, the multipart content type, the version header and the `file` form part stay as they were. Set `AWS_REGION`, `ANTHROPIC_AWS_API_KEY` and `ANTHROPIC_AWS_WORKSPACE_ID` before running it.